Preparing for meetings, writing follow-ups, reviewing calls and pipeline, mapping stakeholders and summarizing customer evidence are all tasks that a Claude marketplace plugin supports using a user's own customer and prospect context. That plugin is Endgame, and the context it draws on is the user's Endgame context. Its page is claude.com/marketplace/plugins/endgame, where these tasks are named as part of a longer, open-ended list.